A page of version history from a Claude Managed Agents memory store on Amazon Bedrock contains at most 20 entries by default. A client of the beta List Memory Versions endpoint can shrink that to a single version or raise it as high as 100 per page. Asking for content with `view=full` lowers the ceiling to 20, so larger pages are available only without it. The query parameter that sets this page size is `limit`.

```http
GET /anthropic/v1/memory_stores/{memory_store_id}/memory_versions?limit=50
```